**Can't I just test Linked billing using the same Claude organization my app lives in?** Setting up another one feels like overkill.

**Answer:** Use a second organization. Linked billing (beta on the Claude API) bills requests to a customer's Claude organization, and the purpose of the test is to check which organization pays. A test customer is a second Claude organization that you own, which lets you make that check yourself.

The test organization has a payment requirement too: it must pay Anthropic directly, either through invoiced billing or with credit that can pay for these requests. You also need a person with the Admin or Billing role there to approve your app on its behalf, listed among the app's **Test users** until the app is live.